SEP-2085 (created 2025-12-05, Final) sets the rule for the Model Context Protocol (MCP) project when no Lead Maintainers remain. The Core Maintainers must appoint a successor by majority vote, and they must do so within 30 days. In the period before a new Lead Maintainer is appointed, the project operates by a two-thirds vote of the Core Maintainers. Two different thresholds therefore apply: a majority for choosing the successor and two-thirds for running the project in the interim. The SEP preserves the accepted design and omits later changes.